# Worked example: handing a flaky test to a Claude Code background agent

A developer wants Claude Code to look into an intermittent test failure while the terminal stays free for other work. The `--bg` flag, whose long form is `--background`, fits:

```bash
claude --bg "investigate the flaky test"
```

Before anything starts, Claude Code checks workspace trust for the directory. The session then launches as a background agent, and the command returns at once after printing the session ID and the commands for managing it. With an ID such as `7c5dcf5d`, the developer can read recent output or end the session:

```bash
claude logs 7c5dcf5d
claude stop 7c5dcf5d
```

Adding `-p` here would be a mistake, since `--bg` can't be combined with `-p` or `--print`.

The developer has also defined an agent named `my-custom-agent`. The `--agent` flag selects the agent for the current session and overrides the `agent` setting. Paired with `--bg`, it runs that specific subagent in the background:

```bash
claude --bg --agent my-custom-agent "investigate the flaky test"
```

A third variation needs no Claude session at all. Combining `--bg` with `--exec` runs a shell command as a background job, which would suit simply rerunning the test suite.

This developer uses a screen reader and starts interactive sessions with `claude --ax-screen-reader` (v2.1.181 or later). That flag gives flat text free of animations and decorative borders, forces the classic renderer so that `tui` has no effect, and wins over both `CLAUDE_AX_SCREEN_READER` and the `axScreenReader` setting. An attached background session, however, still renders fullscreen.